Duplicate rows keep appearing in a real estate chatbot vendor's review queue. Its sync job inserts a new row for every flagged case that Anthropic's list returns, and some cases now show up two or three times.

Repeats are expected from the Safety Cases API, the beta part of the Compliance API on Claude Platform that lists Safety Cases (Anthropic's cases about flagged messages). When a poller sends `updated_at[gte]`, the API also returns Safety Cases slightly older than that time. It returns a Safety Case again when the case closes or gets a Safety Notice, which is a message from Anthropic.

The fix is to key the stored copy on `id`, such as `rvc_01Hq3Zt8KpWv5NcR2yLbXs7D`. An unseen `id` gets a new row, and a known `id` updates the existing row, so a later `closed` status replaces `open`.